**Q: Claude just called something named `zoom`, and I never defined a tool by that name. Where did it come from?**

It came from the computer use toolset. A single entry of type `computer_toolset_20260801` in the `tools` array exposes 17 member tools, and `zoom` is among them, along with `screenshot`, `left_click` and `type`. You don't declare the members one by one. In the Python SDK, this request is enough to make all 17 available:

```python
client = anthropic.Anthropic()

response = client.messages.create(
    model="claude-opus-5-6",
    max_tokens=1024,
    tools=[{"type": "computer_toolset_20260801"}],
    messages=[{"role": "user", "content": "Save a picture of a cat to my desktop."}],
)
```

Because this is a client toolset, your application has to execute the `zoom` call, like every other member call, in the environment you run.